**anthropics/financial-services**

The GitHub repository anthropics/financial-services holds Claude Cowork plugins and Claude Managed Agent templates built for financial services work. Its named agents, such as Pitch Agent, Market Researcher and GL Reconciler, each ship two ways from one source. One form is a plugin installed in Claude Cowork. The other is a Managed Agent template deployed through the Claude Managed Agents API. Both forms use the same system prompt and the same skills.